**Q: When and how does a Zoom Meeting SDK bot on Linux turn on access to raw meeting data?**

In the "Transcription Bot (Linux)" guide of the partner-built Zoom plugin for Claude, it happens once the bot is in the meeting. A delegate derived from `IMeetingServiceEvent` handles `onMeetingStatusChanged`, and when the status is `MEETING_STATUS_INMEETING` it takes three actions, shown here with logging trimmed:

```cpp
void onMeetingStatusChanged(MeetingStatus status, int iResult) override {
    if (status == MEETING_STATUS_INMEETING) {
        auto* record_ctrl = meeting_service->GetMeetingRecordingController();
        SDKError can_record = record_ctrl->CanStartRawRecording();
        if (can_record != SDKERR_SUCCESS) {
            return;
        }
        SDKError err = record_ctrl->StartRawRecording();
        if (err != SDKERR_SUCCESS) {
            return;
        }
    }
}
```

The bot fetches the recording controller, checks permission with `CanStartRawRecording()`, and then calls `StartRawRecording()`, the call that enables raw data access.